A team lead is about to receive comparison charts that she did not build, and she wants to understand them without asking what a symbol means. The eval-audit-and-sweep skill, from Anthropic's "Picking the Right Model" Code with Claude workshop, includes a review step for this. A sweep runs one eval across models and inference parameters and produces three PNG plots of pass rate against output tokens, cost and time to last token. After generating them, Claude is told to read the PNGs back and sanity-check them as a first-time viewer would, asking two questions. Is anything on the canvas not explained by a legend? Does any legend text state something already obvious from the entries? Claude fixes whatever it finds before showing the plots to the user.